**Diffing a mode-on request against a mode-off request. What should differ?**

Only the system messages inside `messages` change as a result of the toggle. Anthropic's Python orchestration mode example for the Claude API sends the same parameters from its main loop in both states:

```python
with client.messages.stream(
    model=self.model,
    max_tokens=64000,
    system=SYSTEM_PROMPT,
    output_config={"effort": EFFORT},
    tools=[WORKFLOW_TOOL, BASH_TOOL],
    messages=self.messages,
    timeout=REQUEST_TIMEOUT_SECONDS,
) as stream:
    response = stream.get_final_message()
```

Here the model is `claude-opus-5-6`, `EFFORT` is `"xhigh"` and the timeout is 600 seconds. The top-level system prompt stays static for the session, and both tools remain attached when the mode is off. Each request is streamed, and `get_final_message()` supplies the complete response. The toggle needs a model and platform that support mid-conversation system messages, and the bash tool runs commands locally with no sandbox.